**Comparison: incomplete, missing and older pulse day records**

In Anthropic's claude-for-manufacturing plugin, the pulse day record holds one site's figures for one production day. The `morning-plant-pulse` skill writes it, and the Operations Command Center dashboard's trend panel and week-over-week movers consume it. The record's contract separates several ways in which information can be absent, and each gets its own treatment.

| Case | What exists | What the reader does |
|---|---|---|
| Incomplete day | A record with `data_complete` false | Plots a gap for each null metric and plots non-null metrics marked partial. Drops the day from week-over-week averages and says how many days each average rests on |
| No run | No record for a day in the window | Shows a gap labelled *no run for this day* |
| Older format | A record with an older `contract_version` | Reads the fields it knows and treats the rest as absent, per the contracts README |

The first two cases both produce gaps, but the contract treats them as different. An incomplete day has a record, and its `gaps` list names each missing, stale or partial input. A day without a run has no record at all.

An incomplete day can still contribute data. In the contract's sample data, the downtime export for the Fairview site did not arrive for 31 August 2026. The trend therefore has no OEE (overall equipment effectiveness) or downtime value for that date, yet it plots quality, recorded as 0.981, because quality could still be computed.

`data_complete` is true only when the planning, production output and downtime exports each cover the whole production day.